**Q: Which Claude Enterprise MCP tunnel setups on Docker Compose need a cron job, and which can go without?**

It depends on the certificate option you chose. With **Setup token** or **Your own CA**, schedule the renewal command daily, because the proxy's server certificate lasts 90 days:

```bash
cd /path/to/mcp-tunnel && docker compose run --rm -T setup renew-cert --output=dir:/data --renew-before=720h
```

Cron is one way to schedule it. The job must run as a user with access to Docker, and you should alert when it fails.

**Your own server certificate** is the only option that skips the schedule. That deployment has no setup component and no renewal job, so you renew the certificate yourself before it expires.